**A sync job that quietly misses rows**

A backend developer compares her local copy of Claude activity with a fresh download and finds a few events absent, although her job never failed. It polls the Claude Compliance API's `GET /v1/compliance/activities` with `order=asc` (oldest first) and passes the last cursor as `after_id`.

The cause is timing. Activities become queryable only after a short asynchronous ingestion delay. A row that arrives late with a timestamp behind her cursor is skipped, since the cursor has already moved past that point.

For at-least-once delivery, where every event is received one or more times, she adds a second pass. Periodically she re-polls an overlap window by setting `created_at.gte` to a time earlier than her cursor's position. That pass returns many rows she already has, so she deduplicates by each activity's `id` and stores only the new ones.